# Design note: a centrally controlled network allowlist for Agent SDK sandboxes

**Goal.** A platform team runs agents built on the TypeScript Agent SDK and wants a single list of domains that sandboxed commands may contact, with no additions from individual repositories.

**Mechanism.** `SandboxNetworkConfig` has a field for this, `allowManagedDomainsOnly`, which defaults to `false` and works only in managed settings. An SDK application passes it through the `managedSettings` option. Once it is set, only `allowedDomains` entries and `WebFetch(domain:...)` allow rules from managed settings are honored. Allow entries in user, project or local settings are ignored.

**Unlisted hosts.** The team also enables `strictAllowlist`, so that sandboxed commands are denied hosts outside the network allowlist and no prompt is raised. This needs Claude Code v2.1.219 or later and is off by default. It is honored from user, managed or CLI `--settings` settings, so managed settings are a valid home for it. A project settings file is not.

**Precedence.** `allowedDomains` names domains reachable without approval, and `deniedDomains` names domains that can't be reached. Both default to `[]`, and a denial wins over an allowance.

**Scope.** The network configuration covers sandboxed Bash commands and applies when the sandbox has `enabled: true`. It doesn't restrict the WebFetch tool, and `strictAllowlist` leaves in-process tools such as WebFetch ungated. WebFetch access has to be designed with permission rules.

**Known limit.** The built-in sandbox proxy checks the requested hostname against `allowedDomains`. TLS traffic isn't terminated or inspected by default, which leaves room for techniques such as domain fronting to potentially get around the list. A TLS-terminating proxy is a separate configuration task.